The deputy head of a three-person legal team is handling a regulatory inquiry that looks larger than anything the team has faced before. She asks for a rapid write-up and wonders whether it will say anything about bringing in a law firm or will assume the team manages alone.

In Anthropic's legal plugin, the `/brief` skill's notes for incident briefs tell Claude to "Recommend outside counsel engagement if the matter is significant". The recommendation depends on the significance of the matter, so the skill does not call for it in every incident. She starts the brief with `/brief incident` and a description of the inquiry. The skill itself assists with legal workflows but does not provide legal advice, and its briefings should be reviewed by qualified legal professionals before being relied upon.